**Q: Yesterday PR Steward was happily working on my pull request, and today it says `your organization's PR Steward settings no longer cover it`. I didn't change anything! What happened?**

The change came from your Claude organization's settings. Claude Code's PR Steward stops watching a GitHub pull request with that comment when an Owner or Claude Ship admin turned off PR Steward, removed the repository, or removed the author. Ask an Owner or Claude Ship admin to change the settings back. After they do, restart PR Steward by adding the `claude-pr-steward-watching` label or by commenting `@claude steward` on the pull request.